Before approving a new data add-on for his research team, a manager at a small advisory firm wants to know where its cryptocurrency numbers come from. An analyst has asked to use the CoinMarketCap plugin with Claude, and the manager needs a named provider for his notes.

The CoinMarketCap listing in the Claude marketplace answers this. It says that CoinMarketCap MCP, the set of crypto analysis tools that the plugin offers, is powered by CoinMarketCap. The listing goes on to describe CoinMarketCap as "the world's most-referenced cryptocurrency data platform." The manager can therefore record CoinMarketCap as the provider behind the tools, and he should attribute the "most-referenced" description to the marketplace listing, since it is the listing that makes the claim.